**I'm new to the Zoom Video SDK for Linux. How do I tell live transcription which language people are speaking?**

Ask the SDK for its available spoken languages, pick one, and pass that language's ID back. The Zoom plugin's singleton-hierarchy guide in anthropics/knowledge-work-plugins does this on the Live Transcription Helper, the object that handles real-time speech-to-text:

```cpp
IZoomVideoSDKLiveTranscriptionHelper* trans = video_sdk_obj->getLiveTranscriptionHelper();

IVideoSDKVector<ILiveTranscriptionLanguage*>* langs = trans->getAvailableSpokenLanguages();
trans->setSpokenLanguage(langs->GetItem(0)->getLTTLanguageID());
```

`getAvailableSpokenLanguages()` returns an `IVideoSDKVector<ILiveTranscriptionLanguage*>*`, a list of language objects. Each object has a `getLTTLanguageID()` method, and its return value is the argument for `setSpokenLanguage()`. This example selects the first entry with `GetItem(0)`.